A team lead at a help-desk software company needs a key for a ticket-triage service and access for two new engineers. Out of habit from the first-party Claude API, he looks for both in the Claude Console, although the company now uses Claude through AWS.

On Claude Platform on AWS, both tasks belong to AWS. Requests authenticate in one of two ways: with AWS credentials, or with an API key generated in the AWS Console. The Claude Console is not where those keys come from. The **Claude Platform on AWS** service page in the AWS Console has an **API keys** entry in its sidebar.

Organization membership follows the same pattern and is managed in AWS IAM, AWS's identity and access service. To bring in the two engineers, he changes their access in IAM rather than in the Claude Console.